**Framework Integrations guide in the Zoom plugin's video-sdk/web skill**

`examples/framework-integrations.md` is the guide that the Zoom plugin's video-sdk/web skill recommends for apps built with Next.js or Vue/Nuxt. It covers three topics: SSR (server-side rendering) considerations, patterns for generating the JWT on the server, and client-side-only use of the Zoom Video SDK. The JWT token is the server-side generated signature that the skill lists as a prerequisite for the Zoom Video SDK for Web.